**After looping over the stream in Anthropic's Python SDK, where do I read the whole tool input? A full skeleton would help.**

Call `stream.get_final_message()` after the loop, then read `block.input` from each `tool_use` block in its `content`. This version enables fine-grained tool streaming (unbuffered, unvalidated tool input) for a `make_file` tool on `claude-opus-5-6`. Fill in your own schema and messages:

```python
client = anthropic.Anthropic()

with client.messages.stream(
    max_tokens=65536,
    model="claude-opus-5-6",
    tools=[{
        "name": "make_file",
        "description": "Write text to a file",
        "eager_input_streaming": True,
        "input_schema": {...},
    }],
    messages=[...],
) as stream:
    for event in stream:
        if event.type == "input_json":
            print(event.partial_json, end="", flush=True)
    final_message = stream.get_final_message()

for block in final_message.content:
    if block.type == "tool_use":
        print(block.input)
```

The loop prints fragments as they arrive, and the last lines print the assembled input. The Claude API skips JSON validation in this mode, and a `max_tokens` stop can truncate a parameter, so check the stop reason too.